# Operator's reference: where Claude Code reports each signal

Operators can watch Claude Code in three places: the self-hosted runner's logs and metrics, OpenTelemetry trace spans, and the input passed to hooks. The releases of December 10 and 11, 2026 added to all three.

## Self-hosted runner (2.1.346, December 11, 2026)

- **Secret expiry.** The runner gained a daily log warning that begins 30 days before the environment secret expires, and a metric that holds the expiry time.
- **Queueing.** Each runner's `/metrics` gained `claude_code_self_hosted_runner_session_queue_wait_seconds`, which measures how long sessions waited for a runner.

## Trace spans (2.1.346)

- **Failures.** Spans gained `error.type`, request settings and tool names. Failed turns took on the status error, so dashboards and alerts that count that status need checking.
- **Prompts.** `OTEL_LOG_SYSTEM_PROMPTS` adds custom and appended system prompts to spans in terminal and SDK sessions. It stays off unless you turn it on.
- **Offered tools.** `OTEL_LOG_TOOL_DETAILS` was changed so that spans also name the tools offered to the model.

## Hook input (2.1.345, December 10, 2026)

Tool hooks, permission hooks and Stop hooks began receiving `model` and `context_window.context_window_size`.

## Finding the answer

If sessions seem slow to get a runner, read the queue wait metric. For the date on which the environment secret runs out, read the expiry metric. When an error count moves after an upgrade to 2.1.346, consider the new status on failed turns first.